Ravi is the only developer at a small property-management firm, and he would like working code to start from for the service that lets Claude reach his maintenance system without a stored key.

Anthropic provides a sample Claude Tag gateway at github.com/anthropics/claude-tag-wif-gateway-sample, written in Python under the Apache 2.0 license. It listens on plain HTTP, while a gateway needs a public HTTPS address, so Ravi must terminate TLS in front of it.

In `config.yaml` he makes two edits. He sets `audience` to the public address he registers, such as `https://gateway.example.com`. He also adds a `principals` entry for the **Control subject**, the reserved test identity used for the console's connection check and copied from the **Connect a gateway** dialog, with `allowed_services: []` so it maps to no service. The example config contains a placeholder organization ID that isn't his.